**Q: Naming rules for `anthropic_service_account`? Getting a 409.**

A 409 is what a duplicate name returns. In the Anthropic Terraform provider, `name` (String) on the `anthropic_service_account` resource must be unique within the organization, so a second service account cannot take a name that is already in use there.

The format is constrained too. `name` is a slug identifier, meaning it is made of lowercase letters, digits and hyphens. The documentation's sample, `ci-deploy-bot`, fits that pattern:

```terraform
resource "anthropic_service_account" "example_service_account" {
  name = "ci-deploy-bot"
}
```

`name` is also the only required argument of this resource, which manages a named non-human identity in your Anthropic organization. The remaining arguments are optional.